A volunteer webmaster for a local history society has started writing a custom script to turn away AI crawlers, because she doubts that a plain text file would be obeyed.

For Anthropic's crawlers the script is unnecessary. ClaudeBot (possible training content), Claude-User (pages fetched for people's questions to Claude) and Claude-SearchBot (search quality) all respect "do not crawl" signals. They do so by honoring the industry standard directives in robots.txt, the file in a site's top-level directory that holds rules for crawlers.

To keep one bot off the whole site, she names it and disallows the root path:

```
User-agent: Claude-SearchBot
Disallow: /
```

The same pattern works with either of the other two names. She should add it on every subdomain she wants covered, and keep in mind that blocking Claude-User or Claude-SearchBot may reduce the society's visibility in search.